The number of days between a requisition (req) opening and an offer being accepted is what Anthropic's HR plugin calls time to fill. A related measure sets offers extended against offers accepted, and its name is offer acceptance rate. Both are among the five recruiting metrics defined in the `recruiting-pipeline` skill, which belongs to the human-resources plugin in the anthropics/knowledge-work-plugins GitHub repository.